Local session transcript capture is a Claude Enterprise behavior tied to the state of Anthropic's Compliance API. With the Compliance API off, transcript content isn't captured, and content missed this way can't be retrieved later. Capture resumes from the point at which the Compliance API is turned on again. Transcripts that were captured are retrieved with a Compliance Access Key, created in claude.ai, that has the `read:compliance_user_data` scope, but no scope gives access to content from the off period.